Telling a genuine threat apart from routine variation in an AI agent's activity becomes more effective as the baselines of normal behavior get stronger. Where no clear picture of normal exists, nothing serves as a reference point for calling behavior abnormal. This is the reasoning that Anthropic's Zero Trust for AI agents guide gives when it says anomaly detection depends directly on established baselines.